**Q: How much damage could someone do by taking over our Claude Desktop bootstrap server? It's just a config endpoint, right?**

It is far more sensitive than that. Claude Desktop fully trusts the bootstrap server, the HTTPS endpoint your organization hosts to hand each user their configuration. Its response can set inference credentials, the egress allowlist, MCP servers, and every other key in the published schema. Whoever controls the endpoint controls all of those settings.

Treat a compromise of it as a credential compromise. In practice, limit who is able to deploy the service, log every response it sends, and harden it the same way you would any service that issues secrets.